**Pasting a shared `CLAUDE.md` into the prompt**

Many agents start by copying a repository's `CLAUDE.md` or `AGENTS.md`, or some stored memory, into the prompt. When other people can edit that text and the user wouldn't expect Claude to trust it, three locations in a Claude API request are off limits: system messages, the text of user messages, and, for new conversations, `system`. A `tool_result` block is the one that remains. Text that others edit can contain instructions of their own, and the risk this placement guards against is called indirect prompt injection.